The Corporate Development (Corp Dev) template in the S&P Global plugin's tear-sheet skill rejects open-ended strategic questions in its open questions bullet, the part of Integration Considerations that lists what to diligence before a bid. Its two bad examples are "How defensible is X?" and "What is the long-term market opportunity?" The template's reason is that these are analyst questions, not diligence items, and the bullet is meant to focus on concrete, actionable items.